**I figured I could call the Drive API's `GET /changes` with no token to see recent activity, and only add one when paging. Is that how it works?**

No. In the Google Drive API v3, `pageToken` is a required parameter on `GET /changes`, including on the first request. The endpoint reference in the google-drive plugin of anthropics/claude-tag-plugins defines the call as fetching changes since a cursor, and `pageToken` carries that cursor, the marker of your position in the log of modifications. A new client gets its initial cursor from `GET /changes/startPageToken`. A client that has synced before passes the `newStartPageToken` value it stored when it last caught up.